The first best practice in the Claude Cookbook guide "Summarization with Claude" (August 2024) is to craft clear and specific prompts. To constrain what Claude returns, the guide suggests adding instructions such as "don't preamble". A preamble is introductory text placed ahead of the actual content, so this instruction asks for output that begins with the summary itself. The guide offers the phrase as one example of a constraint, not as the only one.